**Feature spec: "Edit message" and "Switch persona" in a chat app built on message threads**

*Background.* The app calls the Claude API with message threads (beta). The first request, the create request, sends the full conversation with `system` and `tools`. Each continue request sends only new messages and the previous response `id`. The app stores its own copy of all messages.

*Constraint.* A thread is append-only, and a response `id` can be continued one time. The backend therefore tracks the latest `id` and continues only from it.

*Edit message.* When a user rewrites an earlier message, the backend must not send the corrected text on a continue request as a replacement. The API does not check new messages against stored ones. A message that is sent again can appear twice in the conversation, or the request can fail. The backend applies the edit to its local copy and sends that conversation with `"thread": {"type": "create"}`. Branching from an older reply works the same way.

*Ordinary sends.* A continue request normally opens with a `user` message that holds the user's next turn or `tool_result` blocks. It never opens with Claude's previous response, since that returns an error.

*Switch persona.* A persona is a different `system` prompt, and `system` can be sent only on a create request. A switch starts a new thread with the full conversation and the new prompt. A change to `tools` or `model` takes the same route.

*Thinking blocks.* On a model with preserved thinking, a change to `system` or `tools` makes the existing `thinking` and `redacted_thinking` blocks invalid. Sending them can return a 400 error that says "bound to a different conversation". The backend strips them from the create request and from any replay after it. The model then answers without that earlier reasoning.